**Q: Native Windows. `/steward` says "Claude Code can't find GitHub CLI (gh)". Retrying does nothing. Fix?**

On native Windows, this message from Claude Code's `/ship` or `/steward` calls for restarting more than the session. Both commands reach GitHub through the GitHub CLI, `gh`. Work through these steps in order:

1. Install the GitHub CLI if you haven't yet.
2. Quit Claude Code, and also quit the terminal, editor, or app that Claude Code runs in.
3. Open a new terminal and run `gh auth login`.
4. Start Claude Code and type `/ship` or `/steward` again.

Step 2 covers the host program too, so if Claude Code was running inside an editor, close the editor itself.